**Questions and answers on cold-start-interview in ai-governance-legal**

The ai-governance-legal plugin in Anthropic's claude-for-legal repository is set up through its cold-start-interview skill, which writes a team's practice profile to a CLAUDE.md file. These answers cover what ends up in that profile.

*What does the skill take from the documents a team supplies?*
It directs Claude to extract four things from these seed documents: the commitments and prohibitions in the policy, the vendor positions, the structure of the impact assessment, and the lists of approved and prohibited tools. Claude is also told to note gaps between the vendor positions in the documents and the ones the team has stated.

*What happens once the profile is written?*
The user is shown a summary and offered a first task.

*A Slack connector was added after setup. Is a new interview needed?*
No. The `--check-integrations` flag re-scans the available MCP connectors and updates the profile's `## Available integrations` table while leaving the full interview alone. It is intended for use after adding a connector such as Slack, document storage or scheduled-tasks.

```
/ai-governance-legal:cold-start-interview --check-integrations
```

*Why might a configured connector show ⚪ and not ✓?*
The ⚪ mark means configured but untested, and it comes with a one-line how-to for confirming the connection. The skill reserves ✓ for a connector where an MCP tool call actually succeeded.

*Is an entry in `.mcp.json` enough to earn ✓?*
It is not. The skill says never to report ✓ from `.mcp.json` declarations alone, because users would be misled into believing something is wired up when it isn't.